A user-invoked skill, in the terms of `/plugin-dev:create-plugin`, is a slash command in a Claude Code plugin that is packaged as a skill. The plugin-dev command says such a skill should include three frontmatter fields in its SKILL.md: `description`, `argument-hint` and `allowed-tools`. It also gives a rule about audience for the body text: the instructions are to be written FOR Claude, not TO the user.